**Image syntax and links in eval traces**

Markdown references connect an eval trace of a Claude-powered app to payloads stored in separate sidecar files. An image uses this form, placed at the point in the turn where it appeared:

```
![](<path from flow root>)
```

Any other binary payload gets a markdown link in the same position. The hill-climbing report can then show a thumbnail, and the analyzer subagent that reads traces can open the real file.